Priya leads a small engineering team and is wary of scrapers that only work inside the tool that made them. Before she approves one, she asks three things: who figures out what data a site offers, whether the code comes with tests, and whether her team can run the result on their own.

The listing for the Zyte Web Data plugin for Claude Code addresses each point. The plugin automatically discovers extractable fields from the target website. It generates web-poet page objects, the code that extracts data from pages, together with pytest test suites. It then wires everything into a standard Scrapy project that the user can run independently. Priya's developers would run `/scrape` with a URL and a description of the data, and they would end up with that project.